`stream=True`, passed to `messages.create` in the Anthropic Python SDK, returns the response as events delivered over Server-Sent Events (SSE). On the synchronous `Anthropic` client a plain `for` loop reads them:

```python
from anthropic import Anthropic

client = Anthropic()
stream = client.messages.create(
    max_tokens=1024,
    messages=[{"role": "user", "content": "Hello, Claude"}],
    model="claude-opus-5-6",
    stream=True,
)
for event in stream:
    print(event.type)
```

`AsyncAnthropic` has the same interface, with the `create` call awaited and the loop written as `async for event in stream:`.